**Questions from a platform team about adopting server-side fallback**

*What does the feature do?* When a safety classifier declines a Claude Messages API request that carries the `fallbacks` field, the API runs the request again on another model within the same call and returns one response.

*Is it generally available?* No. Server-side fallback is a beta, and only select models have it.

*Which platforms offer it?* Two do, both in beta and both through the Messages API: the Claude API, and Claude Models on Google Cloud (Anthropic managed).

*Our agent runs on Managed Agents. Can it use this?* No. Managed Agents doesn't offer server-side fallback, so a refused turn there has to be handled another way.

*Which models are supported?* There are ten:

- Fable: Claude Fable 5.2, Claude Fable 5.1, Claude Fable 5
- Mythos: Claude Mythos 5.2, Claude Mythos 5.1
- Opus: Claude Opus 5.6, Claude Opus 5.5, Claude Opus 5
- Sonnet: Claude Sonnet 5.6, Claude Sonnet 5.5

*Do we need a beta header?* Yes, on each request. A beta header gives access to features before they join the standard API. Either `server-side-fallback-2026-07-01` or `server-side-fallback-2026-06-01` meets the requirement.

*Can our overnight batch job set `fallbacks` as well?* No. Batch processing is one of three things that a request can't combine with `fallbacks`. The other two are a fallback credit token and the client-side fallback middleware, which has the SDK do the retry.